Users of a travel-booking agent used to see notes such as "Checking flights, then comparing hotels" while it worked. After the Messages API code moved from Claude Sonnet 5 to Claude Sonnet 5.6, the longer notes vanished.

These notes are progress updates, written between tool calls. Claude Sonnet 5, Sonnet 4.6, Sonnet 4.5, Sonnet 4, Haiku 5.5 and Haiku 4.5 deliver them in `text` blocks. Claude Sonnet 5.6 puts an update longer than a sentence or two into a `thinking` block, which has no text by default, so the interface stops showing it. An interface that displayed updates on Claude Sonnet 5.5 with the `between_tools` thinking type loses them as well.

To restore them, set `display` in the thinking configuration to `"summarized"`, or to `"updates"` with the `thinking-display-updates-2026-08-18` beta header, and render non-empty `thinking` blocks alongside `text` blocks.